A recruiting platform summarizes résumés with Claude. A staffing agency called Northline has its own Claude organization and wants to pay for its summaries there. The platform's developer is sketching the onboarding flow and needs to know which steps are hers and which are Northline's.

Linked billing, a beta feature of Claude Platform OAuth on the Claude API, splits the work between the two. The developer creates a user profile for Northline, which is a record in her own organization that stands for that customer. Her product shows the "Link your Claude organization" button. Someone at Northline clicks it, arrives at Claude's approval page, and approves the app there. The result is a connection that ties Northline's Claude organization to the user profile she created, and Northline needs to link only once.